Business users with a legal question or request can send it through a single place in Claude. If it is routine, the answer is drawn from the guidance that Legal itself keeps in Harvey; otherwise it goes to a lawyer, whose response returns to the user in Claude. The interactive tool that does this sits in Anthropic's Claude for Legal gallery as an artifact built by Harvey, called Harvey Intake.